Every Friday, a freelance workshop facilitator named Jonas wants a saved copy of the Zoom boards he drew on with clients that week. His automation has to start the export, wait until it is ready, and fetch the result. He assumed one permission would handle all three steps.

Zoom's classic OAuth scopes, the named permissions an app requests, split the work in two. The reference in the partner-built Zoom plugin for Claude associates the Create whiteboard export API with `whiteboard_export:write`, for the user's own export data, and `whiteboard_export:write:admin`, for the account's export data. Get whiteboard export generation status and Download whiteboard export fall under `whiteboard_content:read` or `whiteboard_content:read:admin` instead.

For his own boards, Jonas requests `whiteboard_export:write` to create the export and `whiteboard_content:read` to check its status and download it.